**Q: Claude's tool search only matches on tool names, right? I was about to cram keywords into all my function names.**

That assumption is too narrow. The Claude API's tool search tool, which lets Claude 4.5 and later models find and load tools on demand, covers four parts of each definition in your catalog: the tool's name, its description, its argument names, and its argument descriptions. Take a tool named `search_files`, described as "Search through files in the workspace", with arguments `query` and `file_types`. The word "workspace" is missing from the name, yet it sits in searchable text because the description contains it. The argument name `file_types` is searchable too, and so is any description you attach to an argument.